**Worked example: revising one listing with SEO Optimize Listing for Etsy**

Suppose a seller has an Etsy listing for a knitted scarf and has added SEO Optimize Listing for Etsy from the Claude marketplace. The plugin optimizes a listing for search: it checks the SEO (search engine optimization), writes a clear title and 13 tags from keyword data, improves the description, and sets the right category and attributes. This imagined seller makes two requests.

**First request: "Is my scarf in the right category, and which item details am I missing?"** Questions about categories, attributes or item details are what the `category-and-attributes` skill is for. It checks whether the listing's category is the right one, and it fills in attributes, which are item details such as colour, occasion or size.

**Second request: "Shorten my description."** A seller who asks to improve, rewrite or shorten a description is covered by the `improve-description` skill. Its aim is a rewrite that both buyers and Etsy search understand. The skill also keeps every size, material, care, licence and delivery detail. If the original text gives the scarf's length, names the yarn, explains how to wash it and says how it is delivered, those facts are to stay in the shorter version.

The two skills touch different parts of the same listing. One deals with where the scarf is filed and which attributes describe it, while the other deals with the written description that a buyer reads.